`md.read_h5mu()` is the `mudata` function that loads CITE-seq data stored in MuData format from an `.h5mu` file. CITE-seq data has two modalities, RNA and surface protein. The totalVI reference in the scvi-tools skill of Anthropic's Bio-Research plugin reads the file and then copies each modality out, taking RNA from `mdata['rna']` and protein from `mdata['protein']`.

```python
import mudata as md

mdata = md.read_h5mu("cite_seq.h5mu")

adata_rna = mdata['rna'].copy()
adata_protein = mdata['protein'].copy()
```